Nadia is designing a table to show her operations team their federated access rules for Claude, and she needs to choose columns and a row key before any data arrives.

The example response for the Claude API's List Federation Rules endpoint (`GET /v1/organizations/federation_rules`) shows what a rule looks like. An excerpt:

```json
{
  "id": "fdrl_01SDCCSbTxrXDpWc1phhtcfK",
  "name": "prod-deploy-pipeline",
  "type": "federation_rule"
}
```

The example's `id` begins with `fdrl_`, and its `type` is `federation_rule`. Besides `name`, the rule's fields include `description`, `issuer_id`, `issuer_name`, `oauth_scope`, `token_lifetime_seconds`, `attributes`, `match` and `target`. Nadia uses `id` as the row key and picks `name`, `issuer_name` and `oauth_scope` as columns. `attributes`, `match` and `target` are nested objects, so she puts them in a detail view. Fetching real rules requires an `org:admin` OAuth access token, not an Admin API key.